Bringing your own encryption key to an Enterprise Frontier Safeguards (beta) workspace on Claude Platform on AWS follows a fixed sequence. Create the workspace first, since its compartment ID goes into the sample key policy. Next, make the key in AWS KMS and place it in the workspace's region. This key, called a customer-managed key, is then registered with Anthropic in the Claude Console under **Encryption keys**.